**Briefing: Hubstaff in the Claude marketplace**

Hubstaff has an entry among the plugins in the Claude marketplace, at claude.com/marketplace/plugins/hubstaff. The page carries the tagline "AI-ready workforce insights" and offers an "Add to Claude" link, which opens in a new tab.

**What is on offer.** The listing describes the Hubstaff MCP server, the component through which AI tools work with Hubstaff data. In the listing's words, the server "enables AI tools to understand and work with workforce data in real time." The sentence fixes three points: the server is used by AI tools, its subject matter is workforce data, and the work happens in real time.

**What it is for.** Four activities are named in the Hubstaff listing:

1. Analyzing productivity trends.
2. Identifying workload imbalances.
3. Surfacing operational insights.
4. Interacting with Hubstaff data through natural language and agent workflows.

The first three items describe kinds of findings that a user can draw from workforce data. The fourth describes the ways of working with that data, and it names two of them, natural language and agent workflows.

**Whose claims these are.** The tagline, the statement about real-time data and the four activities all come from Hubstaff's marketplace listing, which presents them as a description of what the server makes possible.